# Design Review: Tracking a CI/CD Run With an MCP Status Resource

**Submitted design.** A Model Context Protocol (MCP) server wraps a CI/CD pipeline. Its tool starts a run and returns a linked resource that reports the run's status, and clients subscribe to that resource to learn when the run completes.

**Basis for review.** The comments follow the reasoning of SEP-1686 (Tasks), created 2025-10-20. That SEP is a Final historical record of the experimental tasks feature in the `2025-11-25` specification, so present requirements come from the current specification.

**Comment 1: allowed, but only a convention.** The SEP called this approach technically feasible and left servers free to use it. It compared the approach to splitting one tool into `start_tool` and `get_tool`: each server invents its own rules, and clients, hosts and models must handle each set.

**Comment 2: the resource's audience is unclear.** Clients have no consistent way to separate ordinary resources, which are meant for the model, from status resources, which are meant for the application. They also lack a standard way to link the returned resource to the tool call that produced it.

**Comment 3: subscriptions only push.** A subscribed client waits for change notifications. It cannot proactively and deterministically check whether the run is still progressing, which was the original purpose of the tasks proposal.

**Comment 4: a better transport does not close the gap.** Fetching a result several times, setting how long it is retained and cleaning it up are independent of message delivery. The sHTTP transport proposals adjusted stream management and retries, while stdio has no equivalent extension points, so the SEP chose the data layer for consistent semantics on all transports.

**Alternative.** The SEP's task primitive augments any request, gives one pattern for deferred results across MCP request types, and can extend to features such as subtasks.